A parts supplier's Go service asks Claude Opus 4.5 for quotes as JSON, assembling the request body by hand with the schema under a top-level field. Pointed at Claude Opus 5.6, the same body earns a 400 error.

That field is `output_format`, the deprecated parameter for structured outputs, the feature that makes replies follow a JSON schema. When it appears in the request body, the Claude API answers with a 400 error unless the `structured-outputs-2025-11-13` beta header accompanies it.

Code coming from Claude Opus 4.5 or Claude Opus 4.1 should move the value to `output_config.format`. The spelling depends on the SDK language:

| Language | Name |
| --- | --- |
| Ruby | `output_config.format_` |
| Java, PHP | `outputConfig.format` |
| C#, Go | `OutputConfig.Format` |

The supplier's hand-built JSON body uses `output_config.format`. A call through the Go SDK would use `OutputConfig.Format`.